**Planning data protection for agent files**

A recovery plan for self-hosted Claude Managed Agents that covers only the database misses the contents of files handled by the preview Files API. Those contents sit elsewhere, the server applies no encryption to them, and any server started from a duplicate of the database (staging is a typical case) is able to delete them if it can reach them. Add your own backups, your own encryption, and single-deployment access for the place they live, the file store.